**Q: What exactly does my MCP server return to make Claude send the file's bytes?**

Return an upload request as your response to Claude's first `tools/call`. In the experimental `io.modelcontextprotocol/files` extension, that is a result whose `resultType` is `input_required`, with a `requestState` and with upload targets in `_meta`. A target says where one file gets sent. This example omits `jsonrpc` and `id`:

```json
{
  "result": {
    "resultType": "input_required",
    "requestState": "...",
    "_meta": {
      "io.modelcontextprotocol/files": {
        "uploads": [
          {
            "fileId": "file-1",
            "url": "https://upload.example.com/u/01JD3V7K2M?sig=...",
            "headers": { "Content-Type": "application/pdf" },
            "credentials": "omit"
          }
        ]
      }
    }
  }
}
```

List one target for each file that has a `size` above 0 and no `data`, the field for bytes sent in the call itself. Your MCP library must support revision 2026-07-28 and let a tool return `input_required` with your own `_meta`.